**Q: I asked Claude in one long sentence to go through my survey results, find the themes, and turn it all into a report. The answer wasn't what I needed. How should I have phrased something that big?**

Break it down. A complex request to Claude should be divided into substeps, meaning the smaller tasks that together make up the whole job. Your request contains several, so you could write them out in order:

1. Read the survey responses pasted below.
2. Group the responses into themes.
3. Summarize each theme in two sentences.
4. Combine the summaries into a one-page report.

Each substep is now a clear and specific instruction, which is what Claude works best with. Add context too, such as who will read the report.